**Okay, I'm confused. I used to have a Skills tab and a Connectors tab in Claude, and now I can't find either one. I'm on Pro. Where did they go?**

They were folded into a single page. One Plugins page now replaces the three separate tabs that Claude had for Skills, Connectors, and Plugins. The change applies on the Free, Pro, Max, and Ultra plans, so your Pro account is covered. Open the Plugins page when you would previously have gone to the Skills tab or the Connectors tab.